# A conversation about `linked_billing_required`

*Two engineers at a company that passes Claude API access on to its customers are reading logs from Linked billing, the beta Claude Platform OAuth feature that bills a request to a customer's Claude organization.*

**Ines:** My retry sets `bill_to` to `self` so that we pay, and it fails with `linked_billing_required`.

**Kwame:** It always will here. Anthropic made our organization limited to billing customers, as it does for some organizations in our line of business. Each model request has to bill a linked user profile, the record in our organization that represents a customer. Advice about paying for a request yourself doesn't apply to us.

**Ines:** But this other request billed a profile and got the same error.

**Kwame:** Look at the profile's `access_type`. We can bill only `passthrough` profiles. One set to `application` is refused that way too.

**Ines:** And the third? It bills the profile that we linked to our own organization.

**Kwame:** That is allowed only while the app's status is **Testing**. With any other status, billing a profile linked to the organization that owns the app returns `linked_billing_required`.

**Ines:** Could I sidestep all this with Message Batches?

**Kwame:** No. Batches can't bill a customer, and neither can Claude Managed Agents, so the limit puts both out of our reach.

**Ines:** Who do we ask about the limit itself?

**Kwame:** Anthropic support, or the Anthropic account team for an organization that has one.

Ines rewrote the request body to send this field, with the `user-profiles-billing-2026-10-01` beta header and a `passthrough` profile named in `anthropic-user-profile-id`:

```json
"billing_policy": { "bill_to": "user_profile" }
```